A tribunal remembers the first two minutes and the last two, according to a Claude skill for litigators, and an oral presentation that is "too thorough" comes across as unfocused. From that it draws a method for rebuttals, closings and arguments: choose the 3-4 most important points, open with the strongest, and concede or pass over the weak ones. Facing a multi-issue submission, Claude should say which issues it would press and which it would drop, drafting the strategy as well as the words. The skill is `brief-section-drafter`, in the litigation-legal plugin of Anthropic's claude-for-legal repository.